# Choosing the right label for a Claude API latency change

Each change that is meant to shorten the wait on a Claude API workload needs a description that matches the evidence behind it. The deciding evidence is the project's eval, the set of tasks used to check answer quality, together with a timing on the same workload.

| What is known about the change | Accurate wording |
|---|---|
| It was timed, and checked on the eval | "Measured" |
| It was timed at most, with no eval run | "Quality not checked" |
| It is written up but not yet measured | "Proposed" |
| It leaves the bill unchanged | "Adds no cost", a statement about dollars only |
| It looks low in risk but has not met the eval | "Least likely to change the answers", plus what would check it |
| It bears on the decision but was never tried | "Untested" |

**"Free" and "safe" are not in the table.** A change can leave spending flat and still alter what the model answers. Caching, streaming and limits get no exemption, since every workload differs. Until the eval shows that quality held, neither word has been earned.

**A low-risk label comes with its test.** A complete entry reads like this: "Caching is the option least likely to change the answers here; an eval run beside the current setup would confirm it."

**Not every option needs a row.** The report carries the handful of changes that influence the decision. Leaving out a relevant option because nobody tried it hides a gap, so it appears as untested. Adding options that have no bearing on the outcome is padding, so those are dropped.